A finance team waiting for an Anthropic invoice for Claude Models on Google Cloud (Anthropic managed) won't receive one. The amounts appear on the Google Cloud bill, since the offering is billed through Google Cloud Marketplace. Behind those amounts, Anthropic does the metering and passes the usage to Google Cloud in units of $0.01 USD, each of which is called a Claude Consumption Unit.